**Review season is coming up. Could I use Claude Enterprise smart reports to judge which of my employees are performing well?**

Anthropic says no. Its October 28, 2026 announcement states that smart reports "aren’t for evaluating individual performance or making employment decisions." The purpose Anthropic gives them is different: helping admins understand adoption and informing investment planning. A smart report works at the level of a team, analyzing a sample of that team's transcripts and grouping the work into workstreams with their spend, deliverables, and points of friction. That fits questions about how a team uses Claude and where to invest, while ratings of individuals and employment decisions fall outside the intended use.